Deck-refresh, a skill in the pitch-agent plugin of Anthropic's financial-services repository, runs in two environments: the PowerPoint add-in and chat. It tells Claude to work out which one it is in before starting. In the add-in, the presentation is open live, so Claude edits text runs, table cells and chart data directly. In chat, the presentation is an uploaded file, so Claude regenerates each affected slide with the new values, keeps every other element exactly as it was, and writes the result back to the file.